**Change request: enable global routing on a Claude workspace**

**Current state.** Our organization once opted out of global routing on Claude Platform. When the new data residency controls arrived, the workspace was configured for us automatically:

| Setting | Now | Requested |
| --- | --- | --- |
| `allowed_inference_geos` | `["us"]` | includes `"global"` |
| `default_inference_geo` | `"us"` | `"global"` |

The first setting limits which inference geos the workspace's keys may use. The second is the geo applied to requests that omit `inference_geo`. The values in the "Now" column are the direct equivalent of the legacy US-only opt-out, which explains why all our API requests have continued on US-based infrastructure with no code edits.

**Reason.** Our data residency requirements have changed, and global routing lets inference run in any available geography for better performance and availability.

**Work required.** Both settings must be updated. Allowing `"global"` without changing the default leaves requests that omit the parameter on `"us"`, and the default has to be one of the allowed geos.

**Cost impact.** Legacy models see none: the migration did not alter their pricing. Claude 4.6 and later models follow current data residency pricing, where US-only inference is 1.1x the standard rate and global routing is the standard rate.

**Capacity impact.** Under our Priority Tier commitment, every token consumed with `inference_geo: "us"` is counted as 1.1 tokens against committed TPM (tokens per minute). This mirrors the way other pricing multipliers, such as prompt caching, affect burndown. Any call that keeps sending `"us"` after the change continues to draw down capacity at 1.1.

**Risk.** If `"us"` were removed from the allowed list, requests that specify it would fail with a 400 error.